Every decision to route a student response toward prior-grade work or on-grade work must rest on the coherence map, not on a list of standard codes. That is the rule in the k12-check-for-understanding skill from anthropics/k12-teacher-skills. Claude obtains the map from the Learning Commons Knowledge Graph through two mandatory calls, one with `direction="backward"` and one with `direction="forward"`, such as:

```
find_standards_progression_from_standard(caseIdentifierUUID, direction="backward")
```